Model size, hardware capabilities, network conditions, prompt complexity, and the complexity of the generated response share one trait: any of them can change how long a large language model takes to answer. A developer looking into slow replies has all of these to consider. The quantity they can affect, the delay between sending a prompt and receiving output, is latency.